**Q: I updated Claude Code through npm this morning and now `claude` just prints `Error: claude native binary not installed.` The update finished with no errors. What broke?**

Start by checking your npm version:

```bash
npm --version
```

If the number starts with `12`, npm skipped Claude Code's postinstall step, the script that puts the native binary in place. npm 12 skips it unless your npm config allows it, and the install still completes, which is why you saw no failure. Windows shows the problem differently: the shell reports that it can't run `claude`. On npm 12, either move to Claude Code's native installer or allow the step in your npm config. With any other npm version, look for another cause, such as disabled optional dependencies or `--ignore-scripts`.